# The life cycle of an on-demand compaction, in four phases

A Claude API client that uses on-demand compaction (beta `compact-2026-09-04`) passes through four phases. Preserved thinking, under which a replayed `thinking` block is checked against the conversation before it, survives only if each phase is handled correctly.

**Waiting.** The client has sent a request with `"compaction": {"type": "summarize"}` and goes on taking turns against the full history. The messages in that request are now frozen. They will never be sent again once the summary takes over, yet the later turns are checked against them as they stood when the compaction request went out. Fixing a typo in an old message during this phase counts as an edit.

**Adopting.** The response holds one signed `compaction` block, and the first request after it arrives adopts it. The client cuts from the front of the history precisely the messages it submitted for summarizing and retains no fragment of them. The block takes the first position, either as a separate `assistant` message or as the first content block of the first kept message. Turns appended during the wait are the kept turns. They remain with their thinking, which goes on verifying.

**Continuing.** Every later request opens with the block and carries the beta header. New turns are appended at the end.

**Compacting again.** The client sends `compaction` on a request that begins with the current block. When the new block arrives, it replaces the old one, and only the newest block is sent from then on. Stacking summaries is not possible, because a request with more than one `compaction` block returns a 400.